**Applying the restored `CMA_SANDBOX_WORKSPACE_KEEP` value**

`CMA_SANDBOX_WORKSPACE_KEEP`, once set back to its usual value after a self-hosted Claude Managed Agents restore, is applied on Docker Compose with:

```
docker compose up --build -d
```

Applying it stops the sandboxes that are running. Work in the running release's Compose directory, in a terminal where `ANTHROPIC_API_KEY`, `ANTHROPIC_AUTH_TOKEN`, `ANTHROPIC_BASE_URL`, and `CMA_SANDBOX_WORKSPACE_KEEP` aren't set. Export `COMPOSE_FILE` there if the stack uses it. For `dispatcher.retentionDays` on Kubernetes, run `helm upgrade` for the sandbox chart with that release's values files, from the top directory of that release's archive.